Scores for a Claude-powered website-testing agent shift between round four and round five, although the only intended edit was small. The developer had assumed that every test case starts in its own fresh environment, but he never confirmed it, and the eval runner's dependencies were free to update.

Hill-climbing on an eval depends on rounds being comparable. If the serving platform or the harness changes its execution semantics partway through, such as environment reuse, batching or defaults, a difference between rounds no longer reflects the edit.

There are two defenses. He pins the runner and its dependencies for the whole loop, from the baseline through the final round. He also verifies the semantics he relies on from run artifacts, the records that each run leaves behind. For this agent, that means checking the artifacts to confirm one environment per case.